Property managers watching a maintenance-scheduling agent have two complaints about its Ruby status page: it never says which action the agent is taking, and it gives no sign when the agent is waiting for a person.

Claude Managed Agents reports both in the session's event stream. Events of type `:"agent.tool_use"` and `:"agent.mcp_tool_use"` (the latter for tools from an MCP server) carry the tool's name in `event.name`. They also carry `evaluated_permission`. A value of `:ask` means that the call is paused for your decision. This happens under the `always_ask` permission policy, and under the `auto` policy when no determination was made.

```ruby
stream = client.beta.sessions.events.stream_events(session.id)

stream.each do |event|
  case event.type
  in :"agent.tool_use" | :"agent.mcp_tool_use"
    puts "Tool: #{event.name}"
    puts "Needs a decision" if event.evaluated_permission == :ask
  else
    # ignore other event types
  end
end
```

The paused call is answered with a `user.tool_confirmation` event.